**Keeping `Notes.md` and `notes.md` apart in a self-hosted memory store**

Suppose a memory store holds both `Notes.md` and `notes.md`. When your Claude Managed Agents worker downloads that store into a self-hosted sandbox, the filesystem decides whether both names can coexist. On a Mac with default volume settings they can't, because the volume ignores case and the paths collide. To avoid this in the beta memory feature, Anthropic recommends a case-sensitive filesystem.